`"summarized"` is the `display` value that makes a streamed Claude API Messages request carry a summary of Claude's thinking, the reasoning it does before answering. The value goes inside the `thinking` field, next to `type`. In the Anthropic Python SDK, with a supported model such as `claude-opus-5-6`, the argument passed to `client.messages.stream` looks like this:

```python
thinking={"type": "adaptive", "display": "summarized"}
```

The summary then arrives as `thinking_delta` deltas that the application can print before the answer. Claude may still skip thinking, in which case no thinking block appears.